Oleg, the IT generalist at a furniture manufacturer, has already created a Salesforce app with the client credentials flow and has its key and secret in hand. He now needs to find where these go on the Claude side so that the sales team can ask about customers.

The place is the connectors tab for Claude Tag. Oleg follows these steps:

1. Open **Organization settings > Claude Tag > Claude's connectors**.
2. Click **Add** and select **Salesforce**.
3. Fill in the connect form, replacing the example host in **Allowed websites** with the org's own host.
4. Click **Connect** to save the connector.

One caution applies before the last click: the first credential added for a service from this tab is on in every workspace and channel as soon as it is saved.